A medical monitor for a liver-metabolized drug wants the worst outcomes and worrying blood results to stand out instead of being buried in one long table.

The safety analyses in Anthropic's clinical-trial-protocol skill (anthropics/life-sciences) separate them. Serious adverse events (SAEs) get their own detailed table, and so do adverse events leading to discontinuation. Deaths get individual participant listings with narratives covering cause of death, relationship to the study intervention and timing relative to last dose.

Laboratory data appear as shift tables, which run from baseline CTCAE grade to worst post-baseline CTCAE grade for hemoglobin, ANC, platelets, creatinine, ALT, AST and bilirubin. The protocol also defines thresholds for Potentially Clinically Significant (PCS) values and reports their frequency by treatment group. The skill's examples are hemoglobin <8 g/dL, ANC <1.0 × 10^9/L and ALT >3× ULN. The monitor would watch the ALT, AST and bilirubin rows.